The Gong plugin for Claude, found in the Claude marketplace, comes with three tools:

- `ask_account`
- `ask_deal`
- `generate_brief`

Two of the tool names begin with `ask_`, one ending in `account` and the other in `deal`, while the third is `generate_brief`. These are the tools named on the plugin's marketplace listing, which describes Gong as bringing revenue insights from Gong AI OS data into Claude workflows.